# Worked Example: Taking a Workshop Agent Past Mock Data and Prose

Priya has completed the guided demo and the breakouts (the agent exercises under `02-breakouts/`) in the `anthropics/agent-sdk-workshop` repository. She then built a breakout of her own in `02-breakouts/my-agent`. Its tools and prompt are set in `config.py`, and its `data/` folder contains JSON that she wrote by hand as mock data. She now has two goals.

**Goal one: real data.** The hand-written JSON was enough to get started, but Priya wants her agent's information to come from an actual service. Among the recipes in the repository's `extend/` directory, `extend/connect-a-real-api.md` addresses this case by swapping mock JSON for a real API call.

**Goal two: output that a script can consume.** Her agent answers in prose, and she plans to pass its results to another program. She turns to `extend/structured-output.md`, the recipe for getting machine-readable JSON output instead of prose.

Priya wonders whether she must study new material before attempting either change. She does not, because the `extend/` recipes add no new concepts and only apply patterns from the guided demo and breakouts that she has already finished. When she cannot remember how a particular pattern is written, she checks `docs/CHEATSHEET.md`, the repository's one-page reference card listing every SDK pattern, which she keeps open beside her editor.